# Briefing: Privilege Safeguards in the litigation-legal Chronology Skill

**Subject:** how the `/chronology` skill, in the litigation-legal plugin of Anthropic's claude-for-legal repository, treats privilege in the timelines it builds.

**Protection is inherited.** The working chronology, the skill's default output, carries a privilege-inheritance notice. It says that the chronology derives from documents that may be attorney-client-privileged, work-product-protected, common-interest or joint-defense material, or a mix, and that it takes on their protection status. Sending it beyond the privilege circle, whether to business stakeholders outside the engagement, opposing counsel or a regulator, can waive protection over both the chronology and the underlying sources. The notice advises storing it with privileged matter material, marking it according to house privilege conventions, and deciding on distribution deliberately.

**The posture is on record.** The header states a privilege posture of A-cleared, B-mixed or C-aborted. It sits alongside the matter slug, the mode (matter or documents), the build date, the source count, entry counts per significance tag and a one-sentence pivot fact. A count of 🔒 flagged entries appears only under B-mixed.

**Flags are provisional.** According to the template, 🔒 privilege flags and the 🔴/🟡/⚪ significance tags are first-pass reads. They need `[SME VERIFY]`, the marker for counsel's judgment, before use in any external work product, including briefs, a statement of facts, a board memo or an outside counsel deliverable.

**The external format filters by default.** The statement-of-facts variant is meant for eventual outside use. When `privilege_posture == B-mixed`, it excludes 🔒-flagged and 🔒-review entries, which don't belong there until counsel confirms their status. Overriding the filter takes an explicit `--include-flagged` acknowledgment, and the output header keeps that acknowledgment permanently.